**Is there a list somewhere in Anthropic's Zoom plugin of Zoom's own sample code, so I don't have to dig through GitHub by hand?**

Yes. The Zoom plugin, a Claude plugin for planning, building and debugging Zoom integrations, lives at `partner-built/zoom-plugin` in Anthropic's `knowledge-work-plugins` GitHub repository. It ships a reference file at `skills/general/references/community-repos.md`, titled "Official Zoom Sample Repositories". Despite the word "community" in the filename, the file is a curated list of official repositories from Zoom, hosted under `github.com/zoom`. Entries are grouped by product or SDK, with groups that include Meeting SDK, Video SDK, REST API and Webhooks. Each group is a table giving the repository link, a star count and a short description.